**Q: Can I skip the `with` block when using `.with_streaming_response` in the Anthropic Python SDK? I'd like to assign the response to a variable and pass it around.**

No. The context manager is required, because it makes sure the response is reliably closed. `.with_streaming_response` is the property for streaming the HTTP response body from the Claude API yourself, so open it in a `with` statement and do your reading inside the block:

```python
from anthropic import Anthropic

client = Anthropic()

with client.messages.with_streaming_response.create(
    model="claude-opus-5-6",
    max_tokens=1024,
    messages=[{"role": "user", "content": "Hello, Claude"}],
) as response:
    print(response.headers.get("request-id"))

    for line in response.iter_lines():
        print(line)
```

If a helper function needs `response`, call that helper from within the block.